An administrator at an engineering consultancy turned off the automatic mode in Claude Desktop and assumed that only his users would review shell commands. The company runs Claude through Vertex AI, and he learns that the commands get another check.

Claude Desktop v19.39161.1 (2026-12-17, also covering 19.39161.0) made this change to the managed setting `autoModeEnabled`. Even if it's `false`, the organization's provider checks the Claude tab's shell commands in Manual mode. The release extended that check to these providers:

- Amazon Bedrock, except Sonnet 4.5, Opus 4.1, and older models
- Vertex AI
- Foundry
- Claude Platform on AWS
- Claude Models on Google Cloud (Anthropic managed)

His Vertex AI deployment is on the list, so setting `autoModeEnabled` to `false` doesn't stop the provider's check.